**Q: New to the Claude hackathon scene here. Am I right that Adam Hnaien, from the ARIA team, meant to stay in industrial AI after the Built with Opus 4.7 event?**

You are. Anthropic's June 15, 2026 article on the Built with Opus 4.7 hackathon winners reported that Hnaien planned to continue exploring opportunities in industrial agentic AI, and to use the API credits to continue building and experimenting. Hnaien is a self-taught engineering student experienced with Claude Code and multi-agent workflows. With Idriss Benguezzou he built ARIA (Adaptive Runtime Intelligence), a system in which five agents watch live signals from factory machines and produce work orders when a failure is detected or predicted. ARIA won the Best Use of Claude Managed Agents prize.